**My rule has always been "anything other than `tool_use` means the turn is over." Does that hold for the orchestration example's main loop?**

Not quite. Anthropic's Python orchestration mode example for the Claude API makes two exceptions:

```python
self.messages.append({"role": "assistant", "content": response.content})

if response.stop_reason == "pause_turn":
    continue
calls = any(block.type == "tool_use" for block in response.content)
if response.stop_reason not in ("tool_use", "max_tokens") or not calls:
    text = "".join(
        block.text for block in response.content if block.type == "text"
    )
    return text
```

The response content is always saved as an assistant message first. A `pause_turn` stop simply goes around the loop again, and a `max_tokens` stop keeps the turn alive if the response contains `tool_use` blocks. The joined text is returned when the stop reason is neither `tool_use` nor `max_tokens`, or when there are no tool calls. Iterations are capped at `MAX_MAIN_TURNS`, after which the turn returns "(hit the main loop turn limit before finishing)".